**`claudeCode.attachOpenFile`**

`claudeCode.attachOpenFile` is the setting in the Claude Code extension for VS Code that turns off sending the open file's path with your next message. Version 2.1.334 (December 1, 2026) widened when the path is sent: it began going along right after VS Code starts or reloads, whereas earlier it went only after a click in the file.